`.with_streaming_response`, which lets you stream an HTTP response body yourself, has three rules on `AsyncAnthropic`, the async client of the Anthropic Python SDK. Open the response with `async with`. Loop over `.iter_bytes()`, `.iter_text()`, or `.iter_lines()` using `async for`. Await the remaining methods, such as `.read()`, `.text()`, `.json()`, and `.parse()`.

```python
import asyncio
from anthropic import AsyncAnthropic

client = AsyncAnthropic()


async def main() -> None:
    async with client.messages.with_streaming_response.create(
        max_tokens=1024,
        messages=[{"role": "user", "content": "Hello, Claude"}],
        model="claude-opus-5-6",
    ) as response:
        async for line in response.iter_lines():
            print(line)


asyncio.run(main())
```